A product manager for a gift-finding service sees a row of suggested items in chat and asks whether shoppers can be told, on each card, why that item was picked.

The carousel pattern in the widget-templates reference of the `build-mcp-app` skill (mcp-server-dev plugin, anthropics/claude-plugins-official) handles this by putting Claude's reasoning in each item. A carousel here is a widget showing several items as cards in a horizontal scroll rail. Every item carries a `note` field, and the widget renders it as a small callout on the card, which gives users the "why" inline. The reference lists this among the patterns that tested well. Its template styles the callout as small grey text with an orange bar on the left:

```css
.note { font-size: 12px; color: #666; border-left: 3px solid orange; padding: 2px 8px; margin: 8px 0; }
```